A research-tools developer has a helper agent that reads long reports, and he wants it to condense its history sooner than the main conversation does. His desktop client also wants to display which Claude Code version it is talking to before the user sends anything.

Both needs were covered in version 0.3.296 of the TypeScript Claude Agent SDK. It added `autoCompactWindow` to `AgentDefinition`, the type that describes a subagent, so that a subagent can auto-compact earlier than the main conversation's window. He sets it on the report-reading subagent's definition.

The release also added `claude_code_version` to the `initialize` control response. Since that field lets clients know the CLI version before the first turn, his client can read it from the response and show the version right away.